Team and Enterprise are the account types named for the October 14, 2026 beta that lets Claude answer in channels shared between organizations. Anthropic's Claude changelog categorizes that release under the IT and admins department, with Slack as the surface where it appears. The release in question is Claude Tag support for Slack Connect channels, the name for Slack channels that one organization shares with another.